Should a profile switch in the Claude Platform `ant` CLI last for one command or for the commands that follow? For one command, name the profile (a stored sign-in) in the invocation: `ant --profile other-ws models list` or `ANTHROPIC_PROFILE=other-ws ant models list`. With `default` active, later commands stay on `default`. For a switch that later commands follow, change which profile is active. Signing in with `ant auth login --profile other-ws` already does that as a side effect, and the command that switches back is `ant profile activate default`.